`fast speed not supported for model` is the message a developer gets when saving a dispatch-assistant agent for a towing company with `speed` set to `"fast"`. His self-hosted Claude Managed Agents server uses the `bedrock` inference provider, and he had expected the defaults he knew from the Claude API.

Fast mode is off by default with `bedrock`, and also with a model gateway in any format other than `anthropic-messages`. The server has to be told, model by model: set `fast_supported` to `true` in that model's entry. He should do so only if the provider really serves that model in fast mode. Otherwise the agent saves but its turns can fail.

The same switch doesn't carry over to every provider. With `vertex`, fast mode is not available. With `foundry`, fast mode is a separate model, and setting `fast_supported` on the standard `claude-opus-5-5` model makes every turn fail for agents requesting fast mode.